**Finding the context that a Claude prompt is missing**

A prompt for Claude should include as much context as possible, and a writer needs some way to tell what has been left out. Imagining an uninformed reader serves that purpose. If such a reader would be lost at a team's internal abbreviation or an unexplained reference to "the report," the prompt should spell those out. The technique is to pretend that the instructions are going to someone with no background knowledge of the subject.